Cleanup in a Zoom Contact Center app belongs at the end of an engagement, and a tab switch is the wrong trigger for hard cleanup. Whether the app is visible is likewise not the same as how long its process lives. These two cautions come from the partner-built Zoom plugin in Anthropic's knowledge-work-plugins repository, whose Contact Center lifecycle guide counts both among the failure modes to avoid.